Public reachability is the test for whether a Model Context Protocol (MCP) server works with Claude Platform on AWS. A server exposed over the public internet is supported; one that is not exposed that way is unsupported on this Anthropic-operated platform. The reason is a gap in the current feature set: MCP tunnels are one of the capabilities not offered there at present, even though Claude Platform on AWS otherwise uses the Claude API endpoints directly.